The unified HIPAA configuration switches off these items for a Claude Enterprise organization coming from chat only. An Owner can restore them in Organization settings:

- Artifacts, including existing ones, which are not deleted (accept the notice again)
- Ask your org and interactive content (Capabilities > Data sources)
- Connectors in artifacts (Capabilities > Visuals)
- Claude for Microsoft 365's "Let Claude work across apps" (Office Agents)
- Claude Design and Claude Science (each product's own page)
- Cloud session sharing (Data and privacy > Sharing)
- Computer access (Capabilities > Remote sessions)

Members also need to approve their local scheduled tasks again.